The timeout budget for an Inference hooks verdict (Claude Enterprise only) has four parts to pay for: the connection, the TLS handshake, the request and the response. It is not just the processing time of your AI security server, the service that decides allow or deny. If the connection attempt fails and Anthropic makes its one retry, that retry gets no fresh budget. File frames have their own timeout, which also counts the time to send the frame, so a slow link combined with a large frame can exhaust it.